**Q: Can the `ant` CLI break down usage and cost by claude.ai Project? What about by tag?**

Yes to both. Version 2.19.0 of Anthropic's `ant` CLI (2026-12-10) added filtering and grouping by claude.ai Project to the usage and cost reports, along with filtering and grouping by Project tag. That release also added support for Project tags in the Admin API. Version 2.20.0 (2026-12-14) then added chat and session tags to the usage and cost reports. So 2.19.0 is the first release with Project and Project tag breakdowns, and 2.20.0 is the first with chat and session tags in those reports.